John Albert, a business development rep at Anthropic, suggests that every rep on a team can have Claude learn their individual writing style. The aim, as he puts it in his August 7, 2026 article, is that "drafts arrive sounding like the sender." On Anthropic's own team, each rep creates a writing-style profile with a voice skill that reads through documents, messages and emails the rep has written.